A biotech firm's reporting tool lists every Claude project once. After the research team upgraded its main project, the tool began showing what looks like the same project twice, and the developer is searching for a key to merge the rows.

The Claude Enterprise Analytics API has no such key. Upgrading a classic project, which bundles chats, archives it and creates a project in the new projects experience with a `chan_` ID of its own. The chats remain in the classic project.

From then on, the project can appear under two IDs: the old one on `/v1/organizations/analytics/apps/chat/projects` and the new one on `/v1/organizations/analytics/projects`. No field connects the two. To show one continuous history, the developer has to keep a mapping of old ID to new ID in the tool itself and read data from both endpoints.